**I can describe the steps of our process easily enough, but the quality bar is hard to put into words. How do I get Claude Cowork to understand what "good" means for us?**

Add references to your skill. A skill in Claude Cowork is a folder of files that teaches Claude a specific kind of work, and references are the part through which Claude learns what "good" looks like for that work. They can be examples of strong output, style guides, clause libraries, or past work. A useful way to choose them is to ask what you would hand a new teammate as the standard to match. Whatever you would give that person to show the bar is what belongs among the skill's references.